**My Go runner's history keeps growing. Is there a built-in way to condense it?**

*New to this. After many tool calls the conversation is huge, and I was about to write code that trims old messages.*

There is a method for it. On the Go SDK's tool runner (`BetaToolRunner`, the beta helper that runs Claude API tool use loops), `CompactBeforeNextTurn` replaces the conversation history with a summary:

```go
runner.CompactBeforeNextTurn(anthropic.BetaCompactionConfigUnionParam{})
```

The argument is an `anthropic.BetaCompactionConfigUnionParam`, passed here as an empty value. To use the method, put `anthropic.AnthropicBetaCompact2026_09_04` in `Betas`. Keep in mind that the summary takes the place of the history and isn't added alongside it.